A custom tool's result is not a dependable way to introduce a URL for web fetch when a Claude Managed Agents session uses async tools. Web fetch works with async tools in this beta (header `managed-agents-2026-04-01`), but a URL carried in such a result might not count as a URL that appeared in the session. The outcome is uncertain, so an application shouldn't be built on it. If fetching is required, the developer checks that the URL is expected and sends it in a `user.message`.